Working with Anthropic's AI assistant does not have to happen on claude.ai. A Slack user can turn to Claude Tag in Slack, a Microsoft 365 user to Claude for Microsoft 365, and a Chrome user to Claude in Chrome. The fourth option outside claude.ai is Claude Code, the subject of a free course on development workflows.